`resultsStream()` in the Claude PHP SDK makes no promise about sequence: the results of a message batch arrive in any order. The first entry that it yields might belong to `'req-2'` even though `'req-1'` was listed first in `create()`. A loop counter is therefore an unreliable link between a result and its request. The ID assigned to each request is the reliable one, and it is available as `$entry->customID`.

```php
$byId = [];
foreach ($client->messages->batches->resultsStream($batch->id) as $entry) {
    $byId[$entry->customID] = $entry->result;
}
$first = $byId['req-1'];
```